`print_download_summary` is a utility that the Claude Cookbook notebook "Claude Skills for financial applications" imports from its `file_utils` module. After Claude generates a file with a Skill, the Python code passes it the list of download results. The notebook then confirms retrieval before announcing success, checking that the list is not empty and that the first entry's `"success"` value is true.

```python
print_download_summary(results)
if len(results) > 0 and results[0]["success"]:
    print("Portfolio analysis Excel created successfully!")
```